Two parallel arrays, one of values and one of labels, were the older way to show "Red" while submitting `#FF0000` in a single-choice MCP (Model Context Protocol) elicitation:

```json
{"type": "string", "enum": ["#FF0000", "#00FF00", "#0000FF"], "enumNames": ["Red", "Green", "Blue"], "default": "#00FF00"}
```

The label array, `enumNames`, is not standard JSON Schema. Proposal SEP-1330 (created 2025-08-11) kept supporting this pattern as the legacy single select with titles, typed as `LegacyEnumSchema`, and suggested the standards-compliant titled single-select schema in its place. Being Final, the SEP is frozen as accepted, so current requirements come from the MCP specification and its changelog.